Flashcard decks for language learners come out of a pipeline where Claude sorts word lists and writes files, on several different models. The developer wants one setting that acts identically everywhere. For the Claude API's code execution tool, that is `code_execution_20250825`, which covers Bash and file operations and behaves the same on every supported model. The entry in the Python SDK's `tools` list is:

```python
tools=[{"type": "code_execution_20250825", "name": "code_execution"}]
```

The choice changes to `code_execution_20260120` or later in two cases. One is needing REPL state persistence or programmatic tool calling, where sandbox code calls the request's other tools; Claude Haiku 4.5 has neither feature. The other is pairing code execution with the current web tools, because `web_search_20260209`, `web_fetch_20260209` and later versions require `code_execution_20260120` or later as their code execution version.